**Questions and answers: practicing for a debate with Claude**

**What does Claude actually build?**
In the Claude Academy debate practice example, Claude creates a Debate Practice Simulator as a React artifact (an interactive tool made in the conversation). It moves through three phases: a Research Phase, a Practice Interface and an Analysis Phase.

**Does the opponent stay at one level of difficulty?**
No. The artifact uses Claude's API to adjust difficulty according to how you perform. Through the same API it produces counterarguments in real time and evaluates what you say in reply.

**Can Claude tell me what I am likely to be asked?**
Working from your position, Claude can predict the 5-10 topics or questions most likely to come up and help write short response cards for them. A sample request: "Based on my position, what are the 5 questions I'm most likely to get asked? For each one, draft a 30-second response that directly answers the question, uses evidence, and doesn't sound rehearsed."

**My opponent tells moving stories when the data goes against them. Can I rehearse for that?**
Yes. Emotional appeals are among the derailing tactics that Claude can simulate, along with false equivalencies and moving goalposts. Ask Claude to answer your evidence with a compelling emotional anecdote, and then to show how to acknowledge the story and return to the actual question without seeming cold. For any of these tactics, Claude can demonstrate a way to redirect that comes across as neither defensive nor dismissive.